Some tool calls appear in the dashboard and others never do, which puzzles the Go developer behind a ski-resort operations agent on Managed Agents. He turned on one kind of monitoring and expected it to record every tool.

In Managed Agents, the kind of OpenTelemetry tracing that covers a tool depends on what runs the tool:

- **The API runs it:** API tracing covers it, as part of the agent's work in the session.
- **The session tool runner runs it:** Anthropic SDK tracing covers it, in the Python, TypeScript, and Go SDKs.
- **A self-hosted sandbox runs it:** the environment worker in those three SDKs traces it, so the spans come from the SDK instead of the API.

He sorts his tools by where they execute. His lift-status tool goes through the Go session tool runner and needs SDK tracing, while the API-run tools need API tracing.